An eighth-grade teacher plans to photocopy thirty worksheets on which students plot points from −8 to 8, and past copies have come out faint and cramped. The `k12-lesson-plan-creation` skill in Anthropic's anthropics/k12-teacher-skills repository sets rules for math figures in its file `rendering/claude-artifact.md`. Claude is told to draw them in black on white so that they photocopy.

Size has its own requirements. Grid cells are square and at least a quarter inch, which means a grid from −8 to 8 needs about 4 inches. A number line that students mark runs most of the page's width. Since her students do the plotting themselves, the grid on their worksheet carries no points or lines, because any figure that students plot or mark on is drawn blank.